**For debugging, I'd like a log line with the tool and its arguments each time my Claude Managed Agents agent invokes a custom tool. Which attributes hold those?**

On an `agent.custom_tool_use` event, `event.name` holds the custom tool's name and `event.input` holds its arguments. In Python, `json.dumps(event.input)` turns the arguments into a printable string:

```python
import json

with client.beta.sessions.events.stream(session_id=session.id) as stream:
    for event in stream:
        if event.type == "agent.custom_tool_use":
            print(f"\nCustom tool call: {event.name}")
            print(f"Input: {json.dumps(event.input)}")
```

For a custom tool named `run_tests` whose schema requires `test_path`, the log shows that name and a JSON object with the path. Logging the call is separate from executing it: the event's `evaluated_permission` field decides whether your client runs the tool.